Priya, a data analyst, is halfway through typing into a form inside a side panel that a mod drew in Claude Code. She decides she doesn't need the panel and wonders whether she must leave the text field before dismissing it.

She doesn't. Pressing Ctrl+X and then X runs `pane:close`, which shuts the pane even while the field has focus. Claude Code groups keyboard shortcuts by context, meaning the part of the interface where a binding applies. The scroll, resize and close actions for a mod's pane belong to the `Pane` context, active when the pane has keyboard focus. `pane:close` additionally applies in `PaneField`, the context for a focused input field or select in the pane.

To put another key on it for fields, she runs `/keybindings` and edits `~/.claude/keybindings.json`:

```json
{
  "bindings": [
    {
      "context": "PaneField",
      "bindings": { "meta+w": "pane:close" }
    }
  ]
}
```